A campsite booking site built in PHP has a help box where visitors ask about the forecast and fee totals. The page renders a single reply, so the developer's `foreach` over every intermediate message does more than the site needs.

The beta tool runner in Anthropic's PHP SDK, which runs tools when Claude calls them and sends back the results, can return the last message directly. It is created with `$client->beta->messages->toolRunner(...)` using the named arguments `maxTokens`, `messages`, `model` and `tools`. Calling `$runner->runUntilDone()` yields the final message. The two tools here are `BetaRunnableTool` objects, each pairing a JSON schema definition with a closure:

```php
$client = new Client();
$runner = $client->beta->messages->toolRunner(
    maxTokens: 1024,
    messages: [
        ['role' => 'user', 'content' => "What's the weather like in Paris? Also, what's 15 + 27?"],
    ],
    model: Model::CLAUDE_OPUS_5_6,
    tools: [$getWeather, $calculateSum],
);

$finalMessage = $runner->runUntilDone();
foreach ($finalMessage->content as $block) {
    if ($block->type === 'text') {
        echo $block->text, "\n";
    }
}
```